**`custom_id` as the join key for batch results**

`custom_id` ties each result from the Claude Message Batches API back to the request that produced it. You set it when creating the batch, as 1 to 64 letters, digits, hyphens or underscores, and it comes back on the result. The API may return results in any order, which need not match the order of submission, so always match on this field. A Python lookup keyed by it:

```python
import anthropic

client = anthropic.Anthropic()
outcomes = {}
for result in client.messages.batches.results("msgbatch_01HkcTjaV5uDC8jWR4ZsDV8d"):
    outcomes[result.custom_id] = result.result
```